**Questions and answers: cloud sessions, routines and artifacts in Claude Code 2.1.271**

The answers below cover changes released with Claude Code 2.1.271 on September 14, 2026.

**Where did the calendar on the Routines page go?**
It was removed. The Routines page on claude.ai/code, part of Claude Code on the web, moved to a new layout with two tabs, Yours and Templates. Routines appeared as cards in two columns, and the cards showed run status.

**Can an admin restrict a cloud environment to a list of domains from admin settings?**
The release added a Custom network access option to the Cloud environments editor in admin settings for Claude Code on the web. Its allowed-domains list matched the one in the environment dialog on claude.ai/code.

**Does `/fast` work in a Claude Code Remote session?**
Fast mode was added for Remote sessions on both cloud and self-hosted runners. Typing `/fast` in the session applied it, and so did the host's fast-mode setting. The condition was that the user's organization allowed it.

**How many published artifacts can one session watch?**
Version 2.1.271 raised the number to 10 at once, up from 5. Watching means tracking an artifact for republishes made elsewhere.

**What does a Markdown file look like when published as an artifact?**
From this release it rendered as a styled document page, with a title header, document typography and syntax-highlighted code.